**Q: Can I count on every Zoom Cloud Recording endpoint having a plain scope plus admin and master versions?**

Most do, but not all. In the granular OAuth scopes reference of the partner-built Zoom plugin (Anthropic's knowledge-work-plugins repository), Cloud Recording scopes begin with `cloud_recording`, and the typical endpoint lists three forms. Deleting a recording file is an example:

```
cloud_recording:delete:recording_file
cloud_recording:delete:recording_file:admin
cloud_recording:delete:recording_file:master
```

Three endpoints break the pattern. The two transcript endpoints, getting a meeting transcript and deleting a meeting or webinar transcript, have no `:master` form. "List an account's recordings" has the opposite gap: it appears with `:admin` and `:master` but without the base scope.